The Maven Bio connector for Claude enables proactive monitoring of opportunities, according to its Claude marketplace listing. Three kinds of signal are named: FDA actions, trial readouts and press releases. The signals are scoped to the entities that a monitor tracks, and each signal carries its source, so every item points back to where it came from.